**Code review: moving a fast mode request off Claude Opus 4.6**

A pull request dated May 29, 2026 switches a Claude Messages API integration from fast mode on Claude Opus 4.6 to Claude Opus 4.7. The changed JSON body fields are:

```json
{
  "model": "claude-opus-4-7",
  "speed": "fast",
  "temperature": 0.2
}
```

**Comment 1, on the motivation.** The move is warranted. Fast mode for Claude Opus 4.6 was deprecated on May 28, 2026, with removal roughly 30 days later. The two migration targets are fast mode for Claude Opus 4.8 and fast mode for Claude Opus 4.7. The Claude Opus 4.8 version launched as a research preview on the Claude API only.

**Comment 2, on `speed`.** The pair `speed: "fast"` and `model: "claude-opus-4-7"` is correct and has been supported since May 12, 2026. The request also has to carry the `fast-mode-2026-02-01` beta header. Fast mode is a research preview that generates output tokens significantly faster at premium pricing, so please confirm the cost is accepted.

**Comment 3, blocking.** Remove `temperature`. Claude Opus 4.7 returns a 400 error when `temperature`, `top_p`, or `top_k` has a non-default value. Choosing Claude Opus 4.8 wouldn't help, because it rejects these values in the same way.

```json
{
  "model": "claude-opus-4-7",
  "speed": "fast"
}
```

**Comment 4, optional.** Since cost is under review, log `usage.output_tokens_details.thinking_tokens` from the response. It shows how many billed output tokens were extended thinking, and it requires no beta header. If this client streams, read the value from the final `message_delta` event, the only event that carries the breakdown.